An AI adoption rate of 89%, measured across an entire organization, was one of the results Anthropic cited on January 21, 2026, when it wrote about trends in agentic coding. The same organization had deployed 800+ agents internally, according to Anthropic's article "Eight trends defining how software gets built in 2026." The company with those figures was Zapier.